**Q: Self-employment tax formula in tax-season-organizer?**

The skill in Anthropic's Small Business plugin computes US self-employment (SE) tax on annualized net profit, meaning projected full-year profit rather than year-to-date profit:

```
SE tax = annualized net profit × 0.9235 × 0.153
Adjusted net = annualized net profit − (SE tax / 2)
```

Half of the SE tax is subtracted because that deductible half offsets income. For an illustrative annualized net profit of USD 120,000, SE tax comes to USD 16,955.46, half of it is USD 8,477.73, and adjusted net is USD 111,522.27. These figures are prep material for an accountant, not tax advice.